An incident thread at a ticketing company has been running since morning. Around noon, an admin finished connecting Sentry, yet when Elena, the support engineer in that thread, asks Claude about the failing payments, it doesn't bring in any errors. A coworker who started a fresh thread in the same channel got stack traces without extra effort.

This difference matches how Claude Tag's Sentry connector reaches threads. New threads pick up the connector on their own. In an existing thread, you ask Claude to use the service by name. Elena can stay where she is and write something like:

```text
@Claude use Sentry to pull the latest errors for the payments project.
```

She could also open a new thread. In both cases the channel has to be one where the Sentry connector is on.